Looking up the Account ID, Client ID or Client Secret for a Zoom Team Chat app takes one stop, because all three appear together. Only the secret needs an extra action, a click on "View", to be displayed. The Zoom plugin's setup guide for Team Chat, published in Anthropic's knowledge-work-plugins repository, directs developers to find them by navigating to App Credentials and then Development.